Messages API vision on Amazon Bedrock lets any Claude model receive images, under three conditions. First, the image source has to be base64, meaning the encoded image is embedded in the request body; a `url` source or a `file_id` from the Files API is not available there. Second, each image is limited to 5 MB, measured in its base64-encoded form. Third, Amazon Bedrock has a lower total request size.